## Three ways Claude Code connects to an LLM gateway

An LLM gateway sits between Claude Code and an upstream provider, the service it forwards requests to. What the gateway receives depends on how each developer connects. The connection method decides the model IDs, the `anthropic-beta` capability values and the request fields that Claude Code sends, along with the defaults it applies. A gateway sees one of three client behaviors.

**Cloud provider format.** The developer points a provider base URL at the gateway and enables that provider. For Amazon Bedrock, the pair is `CLAUDE_CODE_USE_BEDROCK=1` and `ANTHROPIC_BEDROCK_BASE_URL`. For Google Cloud's Agent Platform (formerly Vertex AI), it is `CLAUDE_CODE_USE_VERTEX=1` and `ANTHROPIC_VERTEX_BASE_URL`. Claude Code adopts that provider's model IDs, request fields and defaults.

**Anthropic Messages format.** The developer sets `ANTHROPIC_BASE_URL` to the gateway. Claude Code behaves as though it were calling the Claude API, and it has no way to tell which upstream the gateway forwards to.

**Claude apps gateway sign-in.** The developer signs in to a Claude apps gateway, Anthropic's self-hosted gateway. It speaks the Anthropic Messages format but can route to any upstream. For that reason Claude Code limits itself to the `anthropic-beta` values and model-capability assumptions that Amazon Bedrock and Agent Platform also accept.

The usual failure arises when the format arriving from Claude Code differs from the format the upstream accepts. An example is a gateway that takes Anthropic Messages requests and forwards them to Amazon Bedrock. The responsibility for bridging the two formats lies with the gateway.